**Are the classifiers that ship with Claude Approvals free? I figured only the custom ones cost money.**

The built-in ones can cost money too. In Claude Approvals, a public beta for organizations on Team and Enterprise plans, any classifier run that calls a model is billed by tokens to your organization's usage credits.

Two classifiers come with the product, and they bill differently:

- `claude/diff` is billed for each answer that calls a model.
- `claude/code_review` is billed as Code Review.

Custom classifiers, which you define in `.claude/classifiers/<name>/` and name in rules as `repo/<name>`, are billed for each run, whether or not that run produces an answer.